# File approvals for managed MCP servers in Claude Desktop on 3P

Administrators of Claude Desktop on 3P can let Claude exchange files with managed MCP servers, the connectors that they deploy to devices. Claude Desktop 19.56994.0 and later add a layer of user approval to those exchanges.

## The first-file question

Sending and saving are approved separately. Before Claude sends a server its first file, it asks the user once. Before Claude saves the first file that the server offers for download, it asks once more. **Auto mode** and bypass permissions mode don't skip these two questions. Once the user has agreed, whether Claude asks before a call depends on the tool's policy (`allow`, `ask`, or `blocked` in the entry's `toolPolicy`) and on the permission mode.

## How long an approval holds

Three events end an approval: the user disconnects the server, the administrator removes the server's entry, or the administrator changes the entry's `url`. Where `mcpPersistentAlwaysAllowEnabled` is `false`, the approval doesn't outlive the session.

## Files outside the session's folders

A Code session on the device can also send a file that lies outside the session's folders. These files follow a different rule: Claude asks about every one of them, and bypass permissions mode is the exception in which it doesn't ask. An administrator who sets `blockReadsOutsideWorkingDirectories` to `true` removes the ability, and Claude can't send such files.

## Earlier versions

Devices that run a version before 19.56994.0 behave differently. Claude asks no separate question about files there, and the limits apply to a call as a whole: the files of one call can total up to 100 MB to send and 25 MB to save.